Anthropic's "The Founder's Playbook: Building an AI-Native Startup" says to keep a human in the loop when collecting user feedback. Its example is a user who says "this is great but I wish it could also...," a remark that needs interpretation. The request could be a core need or a nice-to-have. It could be specific to that customer or representative of a segment. The missing feature could be the real problem, or the cause could sit upstream in onboarding. The guide's position is that no tool can answer those questions.